**`Container` on the request that answers a programmatic tool call**

`Container` on `anthropic.MessageNewParams` is a union of type `anthropic.MessageCreateParamsContainerUnion` in Anthropic's Go SDK. Under programmatic tool calling (a custom tool with `AllowedCallers`, declared beside `CodeExecutionTool20260120Param`), it becomes mandatory on the request sent after a pending call. Its `OfString` member holds the container id there:

```go
Container: anthropic.MessageCreateParamsContainerUnion{OfString: anthropic.String(id)},
```

The Claude API rejects that follow-up request when the id is missing. The prior response exposes its container id as `response.Container.ID`.